**I'm new to the Claude API's organization endpoints. What inputs do I need in order to add a workspace to a telemetry destination, and where do they go?**

You need two IDs, and both are string path parameters in the URL of the Add a Telemetry Destination Workspace endpoint:

```
POST /v1/organizations/telemetry_destinations/{destination_id}/workspaces/{workspace_id}
```

- `destination_id` is the ID of the telemetry destination, the place your spans are sent. It looks like `tdst_...`.
- `workspace_id` is the ID of the workspace you are adding to that destination's list. It looks like `wrkspc_...`.

The endpoint also accepts an `anthropic-version` header, which is an optional string, for example `anthropic-version: 2026-10-21`. The prefixes help you avoid swapping the IDs: `tdst_` comes first in the path, and `wrkspc_` comes last.